The Claude Code extensions for VS Code and JetBrains are available in Claude Enterprise but are not covered under Anthropic's Business Associate Agreement (BAA). Claude Code routed through an LLM gateway or a custom base URL has the same status. So does Claude Code through Amazon Bedrock, Google Cloud's Agent Platform or Microsoft Foundry.